**Working around GPU crashes when Claude Desktop launches**

A GPU driver crash or a rendering problem at launch can be worked around with a GPU-related switch like `--disable-gpu`, but a Microsoft Store install offers no way to pass flags on the command line. Claude Desktop v2.110.0 (2026-09-15) addressed this by accepting such switches from the `claude_desktop_config.json` file and applying them ahead of graphics startup. The setting that the release introduced for this purpose is named `chromiumFlags`.